An empty JSON file has been open for twenty minutes on the laptop of an intern at a ferry operator, who was asked to set up a timetable assistant and doesn't know which parts to fill in. The agent builder in the Claude Console removes the guessing by walking through each field of a Claude Managed Agents agent definition. Under model and system prompt, he picks a model and writes the prompt in a full-width editor. Under MCP servers, he adds remote servers by URL and authenticates the agent to act on his behalf. Under tools, he chooses from a pre-built agent toolset and MCP tools. Under skills, he attaches Anthropic or custom skills from the organization's library. Console shows the equivalent API request as he goes, ready to copy into code. The builder is in beta on every model.